**Reconstructing what a desktop agent did**

Troubleshooting a run of Claude's computer use tool is easier with a record of every action, its parameters and its result. In Python:

```python
import logging

def log_action(action_type, params, result):
    logging.info(f"Action: {action_type}, Params: {params}, Result: {result}")
```

Two companion habits apply while actions run. Some applications respond slowly, so a short wait such as `time.sleep(0.5)` after a click gives the interface time to update. Requested actions should also be checked for safety and validity first, for instance by refusing a `left_click` whose `params["coordinate"]` fails `0 <= x < display_width and 0 <= y < display_height`. The three practices are action logging, action delays and action validation.